Building a cost forecast for a pet-care Q&A service, the founder assumes that every retry after a Claude refusal gets the discounted rate. One kind of retry does not.

Fallback credit (beta, header `fallback-credit-2026-07-01`) bills a retry on another model at cache read prices, which differ by model, when the retry sends the refusal's credit token. If the API rejects retries with 400 errors, recovery steps down: first a continuation of the partial response with the token, then the original request with the token, and last the original request with no token. That last step gives up the credit and goes through at the normal price.

The forecast should therefore price no-token retries normally. Most retries redeem the token the first time and never get that far. The step is also skipped when server tools have run, since it would run them again.